**Q: When should a Claude API federation rule use `claims`, and when do I need `condition`?**

Use `match.claims` for exact `{claim: value}` matches against top-level claims of the verified JWT. It can match only string-valued claims.

```json
"claims": {"event_name": "push", "ref": "refs/heads/main"}
```

Switch to `match.condition` for non-string claims, or for logic that the structural fields can't express. It holds a CEL expression over the claims, up to 4096 characters long:

```json
"condition": "claims.repository_owner == 'my-org'"
```

The expression must evaluate to a boolean, and `claims` is the only variable that it may reference. A constant-true expression, such as `true`, is rejected with 400 when you send it to `POST /v1/organizations/federation_rules`.